A Claude Desktop usage report, sent when a third-party (Desktop 3P) deployment has usage analytics on, contains only these items: a session count (one per conversation in the Claude or Code tab); input, output, cache read, and cache write token counts per conversation and model; an estimated cost; the tab, such as `cowork`; the model identifier; the date and time; a random conversation identifier; and a random app installation identifier. It also lists the app version, operating system type and version, processor architecture, and the fixed product label `claude-desktop`. Crash reports and product analytics carry the same installation identifier.